**Q: How does a shingle maker's CEO fit AI into an old-school quality culture?**

David Humphreys, Chairman and CEO of TAMKO Building Products, told Anthropic that the story began long before AI. For decades, he said, TAMKO's culture has been built on the quality teachings of W. Edwards Deming and on Six Sigma. He described the idea behind both as simple: "in manufacturing, variation is the enemy, and data is how you fight it." A line that runs the same way every day makes a good product at a good cost, he explained, and a line that drifts does not.

Because of that background, TAMKO did not treat generative AI as separate from how it already ran the company. Humphreys called it "the most powerful tool for fighting variation we've ever had."